`Glob` and `Grep` are Claude Code's built-in search tools. `Glob` finds files based on pattern matching, and `Grep` searches for patterns inside file contents. Their presence depends on the platform: both tools are absent by default on macOS, Linux, and WSL, so you shouldn't expect either in a default session on those systems.